**Four plausible beliefs that break Claude API eval runners**

An eval runner sends test cases through an application and hands the outputs to a grader. Each belief below sounds reasonable and leads to misleading scores.

*"An idle timeout will catch any stuck case."* It will not. A hung streaming connection can emit keepalives indefinitely, so a timer that watches for inactivity never fires. The worker slot comes back only if the runner enforces a hard wall-clock ceiling on the total time of the case, whether or not the stream looks alive. When that ceiling fires, the attempt is written to `errors.jsonl`, the sidecar file for attempts with no scorable output, as a timeout. It is never scored as zero.

*"Retrying at once beats not retrying."* For transient errors such as 429 and 529, a zero-delay loop is the worse of the two. It multiplies cost without showing it, and it can turn one 429 into a torn-down batch. The runner should back off with jitter (a random variation in the wait) and cap the number of attempts.

*"A pass on the second try is still a pass."* If the runner re-runs whole failed cases, it needs an explicit rule for which attempt's grade lands. The default is strict: a case that passed only on retry counts as a fail. The usage of every attempt is counted as well.

*"The variant with the higher number won."* One trial per case gives a point estimate and no error bar. The runner must support reps (repeated trials), and reported figures must come with intervals. When the gap between two variants is smaller than the run-to-run spread, it says nothing about which is better.